Time saved in a chat depends on your presence, because each step needs your direction. Handing an AI an entire workflow is the alternative, and it comes with the need to judge whether the result is trustworthy. A tested skill that works the way you would and an agent that delivers weekly reports on your field are what you take away from "Learn to work agentically", part of Claude Academy's beta course AI Fluency for Scientists.